**How does a change write-up begin in the single-agent-loop-kit plan?**

The Changes section of `skill/templates/PLAN.md`, in Anthropic's single-agent-loop-kit repository, holds one block per change, filled in as the change is made. You copy the block each time. Its heading carries the item number, the change, the variant and the branch or commit:

```
### Item <n>: `<change>` (variant `<vN>`, branch or commit)
```

Directly under the heading comes the comparison with the last kept variant. That comparison is the table produced by the script `compare.py`, along with the tokens used shown next to the estimate.